**Q: What has Manifold built with Claude?**

Manifold says that building with Claude has enabled it to develop AI agents that act as translators between scientists and their technical systems. In the company's words, the agents "translate questions in the semantic space of scientists to execution in the technical space of specialized datasets and tools." Put plainly, a question framed in a scientist's terms is turned into work carried out on specialized data and tools. Manifold states its mission as powering "faster, leaner life sciences," and its comments appear on Anthropic's Claude for Life Science Teams page.